**Is Claude Haiku 5.5 a flat ten cents per million tokens?**

*Someone on my team quoted that figure and I want to confirm before we route our busiest endpoint to it.*

Not quite. Claude Haiku 5.5 has separate input and output prices, and both are starting prices: from $0.10 per million input tokens and from $0.50 per million output tokens. Keep the word "from" in your estimate rather than treating either number as fixed. As for the routing plan, Claude Haiku 5.5 is the fastest Claude model and is intended for high-volume, latency-sensitive tasks, which matches a busy endpoint. Its model ID in API requests is `claude-haiku-5-5`.